**Q: Our users already authorized our Zoom app, and now we need one more permission. How do we ask for it while carrying along the scopes they granted before?**

Add the `include_granted_scopes` parameter to the authorize URL and put the new permissions in `scope`. The zoom-oauth skill in the Zoom plugin shows this pattern for including previously granted scopes in a Zoom OAuth authorize request:

```
https://zoom.us/oauth/authorize?...&include_granted_scopes&scope={additional_scopes}
```

The `...` stands for the rest of the authorize request's parameters. In the skill's example, `include_granted_scopes` appears with no value after it, and `scope` holds the additional scopes being requested.